To test Claude on a task from your own work, you need both something for it to work on and a standard for grading the answer. The material might be a paragraph from one of your drafts, and it must appear in full rather than as a description. The standard states what a passing answer looks like. In Claude Academy's beta course "AI Fluency for Scientists," these are called the input and "what good looks like," and together they form one benchmark item.